A workspace's `inference_data_privacy` settings in the Admin API include two fields that can point at a customer-owned bucket in Enterprise Frontier Safeguards (EFS, in beta): `safeguards_storage` and `transcripts_storage`. Detaching the bucket means giving every field that names it the type `internal`. A single update may carry both. When both name the bucket, the storage part of `inference_data_privacy` in Python looks like this:

```python
{
    "safeguards_storage": {"type": "internal"},
    "transcripts_storage": {"type": "internal"},
}
```